# Decision guide: what to catch when a Claude API stream fails

Choose the handler by asking how the stream failed, then look up your Anthropic SDK language.

## Did the API send an error event inside the stream?

- **Go:** Run `errors.As(stream.Err(), &apierr)`, where `apierr` is a `*anthropic.Error`, the SDK's only error type.
- **Java:** Catch `SseException`, or `AnthropicServiceException` to share a clause with error responses.
- **PHP:** Catch `APIStatusException`, the class that also takes every error response.
- **Ruby:** Rescue `APIStatusError`, which likewise covers both cases.
- **Rust:** Match `StreamError::Event(error)`.

## Did the connection drop after the stream began?

- **Go:** The error is not `nil` and does not match `*anthropic.Error`.
- **Java:** Catch `AnthropicIoException`.
- **PHP:** Expect the HTTP client's exception or nothing. Under Guzzle 7, a reset raises `\RuntimeException`. A server-side close ends the stream silently, so confirm that `message_stop` arrived.
- **Ruby:** Rescue `APIConnectionError`.
- **Rust:** Match `StreamError::Connection(error)`.

## Did the client time out, or fail to connect at all?

- **Go:** Both appear as a non-`nil` error other than `*anthropic.Error`.
- **Java:** `AnthropicIoException` handles both.
- **PHP:** `APIConnectionException` handles both.
- **Ruby:** `APITimeoutError` isolates the timeout, and `APIConnectionError` includes both.
- **Rust:** A failed call returns `CallError::Timeout(error)` or `CallError::Connection(error)`. A timeout in mid-stream is `StreamError::Timeout(error)`.

## Do you want one broad fallback?

Java's `AnthropicException` and Ruby's `APIError` cover all the failures above. PHP's `APIException` covers them except for a dropped stream. Rust needs a match on each of its two types, `CallError` and `StreamError`, which live in the `anthropic` crate's root; `CallError::Api(error)` takes any error response.

When logging details, remember that Java's `errorCode()` and `type()` return `Optional` values and that Ruby's `error_code` and `type` are symbols.